Filing by January 31 is the last of six action items handed to the accountant. Before it come collecting missing W-9 forms, confirming unknowns, reviewing near-threshold payees (those paid USD 400 to USD 599), verifying corporation exemptions, and confirming how overlap with 1099-K forms is handled. The six items form the next steps checklist, the final section of the 1099 prep package produced by tax-season-organizer, a skill in Anthropic's Small Business plugin.